**Q: In a React app on the Zoom Video SDK for Web, where should the listener for remote participants' video live, and how do I unsubscribe?**

Give it its own `useEffect` with dependencies `[client, stream]` (the SDK client and its media stream), separate from the effect that shows your own video. That is the React pattern in the partner-built Zoom plugin's Video SDK Web reference. The handler for `peer-video-state-change` attaches video on `'Start'` and detaches it for any other action, and the effect returns a `client.off` call as cleanup:

```typescript
useEffect(() => {
  if (!client) return;

  const handleVideoChange = async (payload) => {
    const { action, userId } = payload;
    if (action === 'Start') {
      const element = await stream.attachVideo(userId, VideoQuality.Video_360P);
      // Append to appropriate container
    } else {
      await stream.detachVideo(userId);
    }
  };

  client.on('peer-video-state-change', handleVideoChange);
  return () => client.off('peer-video-state-change', handleVideoChange);
}, [client, stream]);
```